**The `zoom` action in the Claude Messages API computer toolset**

`zoom` is a member of the computer toolset in the Claude Messages API. It takes a screenshot of one rectangular region. The cropped region is scaled up to fill the image budget, which makes fine details legible. A call appears as a `tool_use` block whose `name` is `"zoom"`, whose `toolset_name` is `"computer"`, and whose `input` has the type `ComputerZoomInput`. The excerpt below omits the block's `id` and `caller` fields and uses example coordinates.

```json
{
  "type": "tool_use",
  "name": "zoom",
  "toolset_name": "computer",
  "input": { "region": [100, 200, 400, 350] }
}
```